Results leave a self-hosted Claude Managed Agents (beta) worker as `user.tool_result` or `user.custom_tool_result` events, and only for tool calls permitted by the session's permission policy. Around that step sit other jobs: acknowledging the work item, sending heartbeats, fetching the agent's skills, and stopping the item when the work ends. That list is not exhaustive. The Python, TypeScript and Go SDK workers handle these jobs, and they become yours once you implement a custom worker on the Environments Work endpoints.